# Lab: run `check-gateway` on a Docker Compose host

**Goal:** test how an MCP gateway treats the agent identity tokens (JWTs naming an agent) that a self-hosted Claude Managed Agents server signs. In this lab, `agent-identity` was moved into `compose` and root owns the signing key.

**1. Create `check-gateway.yaml`.** The command needs a settings file separate from the server's. Copy in the `mcp` and `agent_identity` sections and nothing else, except `limits.mcp_call_timeout` if the server sets it.

**2. Correct the key path.** `key_file` must name the key's location on the machine running the command. After the edit, the second section reads:

```yaml
agent_identity:
  issuer: https://agents.example.com
  key_file: ./compose/agent-identity/signing-key.pem
  direct:
    audiences:
      - audience: https://mcp-gateway.example.com
        urls:
          - https://mcp-gateway.example.com
```

Had the directory stayed in place, the path would be `./agent-identity/signing-key.pem`.

**3. Pick an agent.** `-agent` takes the ID of an agent that the gateway allows. Gateways should grant access by the `agent_id` claim, because any agent's author can request a token for their audience. For the same reason, subagents need rules under their own IDs.

**4. Run the test**, with `sudo` because of the key's owner. `-config` names the file and `-url` the address to test:

```bash
sudo ./cma-server check-gateway -config check-gateway.yaml -agent agent_011CYm1BLqPXpQRk5khsSXrs \
  -url https://mcp-gateway.example.com/tickets
```

**5. Read the output.** Valid and invalid tokens both go out, and each request produces a line showing the gateway's answer. Success ends with a line beginning `check-gateway: PASS` and exit code `0`. Failure exits with `1` and explains itself on a line beginning `check-gateway:`.

A run tests the `Authorization` header unless you add `-agent-token-header`, which tests `Agent-Identity-Token` instead.